Claude Code just drafted an onboarding flow for Elena, a product manager. One button label is wrong, and she needs images of the screens for a slide deck. She's considering taking screenshots and patching them in an image editor.

That workaround isn't needed. The draft came from the `/design` command (Claude Code v2.1.265 or later), which draws a design as artboards on one canvas and publishes the canvas as a Claude Design artifact. To review it, Elena opens the published artifact in a desktop browser. There she can select an element on an artboard, such as the mislabeled button, and change it. Her edits save automatically.

For the deck, each artboard can be exported as PNG or PDF.